"You can't prompt your way to taste" was Adam Hnaien's reason for handling UX, visual language and the constellation concept himself during the Built with Opus 4.7 Claude Code hackathon. His teammate Idriss Benguezzou kept anomaly detection, threshold evaluation and the KB schema, arguing that prompting cannot supply knowledge of what a maintenance technician looks at. Both estimated that Claude Code produced roughly 80% of the raw lines while they decided domain logic and design by hand, in their factory monitoring project ARIA (Adaptive Runtime Intelligence).